A travel blogger wants to study the sites she competes with, including the links that other websites point at them. She has also started wondering how she shows up in AI products. Before connecting anything to Claude, she checks whether a plugin has tools named for these topics.

OpenRush, an SEO and competitor analysis plugin in the Claude marketplace, lists tools in both areas. For competitors and backlinks (links from other sites to a page), its list includes `discover_competitors`, `compare_keyword_coverage`, `compare_backlink_gap` and `inspect_backlinks`. Its AI-related tools are `discover_ai_citations` and `inspect_ai_visibility`. These six are among the 24 tools on the OpenRush listing. The listing's description says that Claude connected to OpenRush can find your competitors and keyword gaps, and it calls the plugin useful for seeing why a competitor outranks you.